**When a Rust schema carries constraints the Claude API cannot take**

Schemas exported from an OpenAPI spec often hold more than Claude's structured outputs feature supports. A numeric field might declare `minimum`, for instance, which is among the constraints the API does not support, and unsupported features produce a 400 error. Deleting such constraints by hand is one option. A Rust developer can also keep the information by relocating it into each field's description. The Claude Rust SDK does that relocation with this function:

```rust
anthropic::json_schema::transform()
```

The order matters: the schema passes through the function first and is sent to Claude afterward.